**Asking for news and telling the agent to carry on**

A message to a silent Claude agent should get a brief report and also make clear that the task goes on. Anthropic's wording handles the first part with "say in a few words what you're doing" and the second with "then continue." In full it reads: "The user hasn't heard from you in a while: say in a few words what you're doing, then continue." The beta Python example on the Claude API delivers it as a turn-scoped system message (`"clear_at": "next_user_message"`) from a constant called `REMINDER`.